Whether replies stream decides which timeout limit to look at when long replies fail behind a model gateway in self-hosted Claude Managed Agents. For a streamed reply that the gateway buffers, trouble begins after 5 minutes by default, when the server starts a series of possibly billed retries that ends with a failed turn. That threshold is `limits.stream_idle_timeout`. For a reply that isn't streamed, gateway and proxy read timeouts need to allow 20 minutes by default, a figure that comes from `limits.model_call_timeout`.